**Q: I dropped a course. Telling `/law-student:customize` to drop it will just wipe it from my profile, won't it?**

It shouldn't. One guardrail of the customize skill, in the law-student plugin of Anthropic's claude-for-legal repository, is "Never delete a section." When a user wants to "drop" a class, the skill tells Claude to offer to mark it with this label instead:

```
[Archived — retain seed materials]
```

Seed materials are the study documents in the profile, such as casebook paths, prior outlines, graded essays, old exams and syllabi. Claude is also told to explain what changes in flashcard and outline behavior when the class is archived.